**`app.downloadFile` in an MCP App**

`app.downloadFile` is the method that an MCP App, an interactive UI that an MCP server renders in Claude, uses to save a file to the user's device. The call is made in the script of a view, which is one rendered instance of the app's UI in Claude, and it carries the file's contents. A CSV file and an image are typical examples. A shopping list app could wire the method to an export button that saves the list as CSV. The method needs `@modelcontextprotocol/ext-apps` 1.1.2 or later, and Claude doesn't offer downloads everywhere a view can appear.